To learn what each build of a car dealership's sales plugin contains, a developer unzips every archive and counts the folders. The Plugins API for Claude Enterprise organizations reports the contents directly. Every plugin version, the snapshot of files from one upload, has a `components` array with one entry per item. An entry has a `type`, a `name` and a `description`:

```json
"components": [
  {
    "type": "skill",
    "name": "account-research",
    "description": "Researches a customer account before a call."
  },
  { "type": "mcp_server", "name": "crm", "description": null },
  {
    "type": "command",
    "name": "call-prep",
    "description": "Builds a one-page brief for an upcoming call."
  }
]
```

`skill`, `mcp_server` and `command` are example types. Code that prints the list has to handle a `null` description, as in the `crm` entry. Reading versions takes an Enterprise Admin API key with the `read:plugins` scope.